Reading from one client matter while working in another is permitted in Anthropic's commercial-legal plugin (claude-for-legal repository) under a single condition: the practice-level CLAUDE.md has `Cross-matter context` set to `on`. Otherwise Claude is told not to do it. Writes carry their own check, since Claude is instructed to present the changes to the user and get confirmation first. Both rules come from the plugin's `matter-workspace` skill.